**Timing of a new tenant administrator grant**

Adding a tenant administrator in Claude for Government is a self-service action, so Anthropic does not have to do anything for it to go through. The change takes effect immediately. The person who was added finds the tenant admin view available the next time they load the portal.